**Giving `acme-claude-sonnet` the controls of Claude Sonnet 5**

An alias such as `acme-claude-sonnet` can appear in the picker of Claude Desktop on third-party (3P) with everything a Claude Sonnet 5 user would adjust: effort levels in both the Claude and Code tabs, and the **Thinking** switch in the Claude tab. It begins at the level recommended for Claude Sonnet 5, while the cap in `maxEffort` and the default model's starting level in `defaultModelEffort` remain in force. From Claude Desktop 4.29.0, the `behavesAs` field produces this result:

```json
{"inferenceModels": [{"name": "acme-claude-sonnet", "behavesAs": "claude-sonnet-5"}]}
```